**Turning a legal template into a deployed agent**

Getting one of Anthropic's legal templates running as a Claude Managed Agent takes three steps: its skills are uploaded, its leaf workers (the subagents beneath the orchestrator) are created, and the resolved configuration goes to `POST /v1/agents`. A deployer can read about an agent's handoffs and security tier in its per-agent README, and finds `steering-examples.json` shipped alongside it. In anthropics/claude-for-legal, a single command issued inside `managed-agent-cookbooks` performs all three steps:

```
../scripts/deploy-managed-agent.sh <slug>
```